When a Zoom Video SDK client requests a token, the backend has to be told which session is being joined and what name to display for the participant. The Zoom plugin's Video SDK Token Contract Test Spec, found in Anthropic's knowledge-work-plugins repository, makes both pieces of information mandatory. The session or topic identifier for joining travels in `sessionName`, and the in-session display name travels in `userName`. No other input field in the contract is marked required.